**Which failures should I plan for when fetching a file's metadata from the Claude API?**

Four specific error codes are listed for the Get File Metadata endpoint (`GET /v1/files/{file_id}`, in the Claude API's beta files reference): `claude_code_key_creator_not_member`, `cmek_key_disabled`, `cmek_key_network_blocked` and `organization_on_hold`. All four arrive with HTTP status 400, so the status alone won't tell you which one occurred. To separate them, read the value of `error.details.error_code` in the response body.

Those four aren't the whole list of possible failures. Like any method in the Claude API, this endpoint can also return the API's general HTTP errors, so keep a fallback path in your error handling.